# Questions and answers: permissions in the TypeScript Agent SDK

**Which permission modes exist?**
The `PermissionMode` type has six values.

```typescript
type PermissionMode =
  | "default" | "acceptEdits" | "bypassPermissions"
  | "plan" | "dontAsk" | "auto";
```

`default` is the standard behavior, `acceptEdits` approves file edits automatically, and `plan` has Claude explore and plan. `dontAsk` turns would-be prompts into denials. In `auto`, a model classifier reviews actions like shell commands and network requests. `bypassPermissions` bypasses most checks, but not every control is lifted.

**My app uses `auto` mode and `canUseTool` received `autoModeUnchecked`. Can code approve it?**
Show it to a person instead. The option is present when Claude Code is consulting your app as a substitute for auto mode's safety check. It is connected to `askWhenAutoModeCannotCheck` and needs Agent SDK v0.3.339 or later.

**Should the prompt always include an "always allow" button?**
No. If the callback's `suppressAlwaysAllowRule` option is `true` (Agent SDK v0.3.268 or later), leave out any persistent always-allow choice for that request.

**How can the callback tell which MCP server a tool belongs to?**
Read `mcpServer`, shaped `{ name: string; source: string }`. It names the serving MCP server and says where that server's definition came from. Only `mcp__*` tools have it, and it needs Agent SDK v0.3.274 or later, so check that it exists before using it.

**An option set in code seems to have no effect. Why?**
A managed policy may set the same key. In that conflict the managed value applies rather than the programmatic one. There are exceptions, such as an `effortLevel` passed to `applyFlagSettings()`.